**Keeping another plugin out when a Claude Code mod check fails**

To block another mod when your own check of it fails, return `{ refuse: 'the reason' }` from a `.catch` handler on `plugin.register`. From Claude Code v2.1.326, that refusal excludes the entire plugin the other mod belongs to, so it reaches beyond the mod itself. In this JavaScript, `guard` is your hook function:

```javascript
on('plugin.register', guard).catch(async () => {
  return { refuse: 'the reason' }
})
```

No `next.called` check is needed, because the refusal counts even once `next` has resolved. `tool.check` shares that property, and its refusal is `{ decision: 'deny', reason: 'the reason' }`.